**Where an MCP App's `csp` and `permissions` come from**

Looking at the tool alone does not reveal an MCP App's `csp` or `permissions`, because these belong to the UI resource, as does `domain` when it is declared. An MCP App is a tool with a UI widget, and its resource has a URI such as `ui://pros/view.html` and the MIME type `text/html;profile=mcp-app`. The MCP Inspector CLI reads that resource and reports `hasApp`, `toolName`, `resourceUri`, `csp`, `permissions`, `prefersBorder` and `resourceMimeType` as JSON when given `--app-info`:

```bash
mcp-inspector --cli --transport http --server-url https://example.com/mcp \
  --method tools/call --tool-name <tool> --app-info --advertise-apps
```